`line` joined the responses of `GET /v1/models` and `GET /v1/models/{model_id}` in the Claude Models API on October 1, 2026. Its value was the model line that a model belongs to: `opus` for Claude Opus 4.5, for example, and `opus` again for Claude Opus 4.6. The field let code group models without parsing their IDs. A model outside every line had `null` there, so grouping code needs to handle that value.